An admin panel for a tax-form assistant has a slider for how often the stronger model may be consulted. When staff move it during a live conversation, the next request sometimes comes back as a 400.

The assistant uses the advisor tool, in beta on Claude's Messages API (header `advisor-tool-2026-03-01`), with an executor model that consults an advisor model. The slider rewrites `max_uses` in the tool definition, and that counts as an edit to `tools`. The same goes for changing the advisor's `model`, `max_tokens` or `caching`, and for removing the tool entirely.

Any such edit invalidates thinking blocks already in the conversation history. Where the executor model runs the prefix check, the request can be rejected with a 400 error. The developer can apply new slider values only to new conversations, or have the API discard the old thinking blocks by setting `thinking.block_binding.prefix_mismatch_behavior` to `"drop_block"` from that request onward (beta header `thinking-binding-controls-2026-08-01`).